# How to Take an Idea from Claude Code to Claude Design and Back

Claude Design is Claude's tool for creating designs and interactive prototypes on a canvas beside a conversation. Developers can move between it and Claude Code while keeping their work synced.

**1. Pull in your design system.** A design system is your set of brand colors, typography and component patterns. In Claude Code, run:

```
/design-sync
```

Everything you build in Claude Design then starts from your existing components. You can bring in one design system or several, from a GitHub repo, design files, raw uploads or your local codebase. Claude builds with the real components, compares its own output against the design system, and corrects problems before you see them. The Free plan doesn't include design systems in Claude.

**2. Create the design.** On desktop or in the terminal, use:

```
/design
```

Asking Claude to turn your idea into a design is an alternative to the command.

**3. Give Claude your code as context.** Link a code repository so that Claude understands your existing components, architecture and styling patterns. Prototypes are more production-ready from the start as a result. Screenshots, wireframes and other images can be attached at any point in the project.

**4. Hand the design off.** When the design is ready to become software, open the menu under the design's name and choose "Hand off to Claude Code." Claude Code picks up your existing work and builds it in your codebase. It does not start over from a screenshot.